A crossword-clue generator sleeps a fixed five seconds after any failed Claude API call before trying again. Its author picked the number by guesswork and now wants a sounder rule.

The Claude API SDKs already pace their retries. If the failed response has a `retry-after` header, the SDK waits as long as that header says. If it has none, the SDK uses exponential backoff, meaning waits that grow with each attempt, from 0.5 to 8 seconds. With an SDK in place, the hand-written sleep is unnecessary.

If the generator instead sends plain HTTP requests without an SDK, its own code takes on the job. It should follow `x-should-retry` (`true` or `false`) to decide whether to try again, follow `retry-after` for the wait, use backoff, and stop at a retry limit.